**Running linting or logging without using context in Claude Code**

Side effects like logging or linting often have no need to appear in what Claude reads. Claude Code can perform them apart from the main conversation, at no context cost, by running them as hooks. The cost stays at zero unless the hook sends back output that is added to the conversation as messages, in which case that output does occupy context.